**`consecutive_errors` (MCP Inspector load test)**

`consecutive_errors` is the `stoppedEarly.reason` that the MCP Inspector records when it ends a load run because the server appears dead. It triggers once 50 calls in a row have thrown, or once calls have done nothing but throw for a full second. Tool errors are not counted, since a tool error is the server answering. The summary covers the calls that completed, a warning goes to stderr, and the exit code does not change.

```json
"stoppedEarly": { "reason": "consecutive_errors" }
```